**Bounding the fan-out across tickers**

Running analyses for several tickers with a cap on concurrency is plumbing that Anthropic's research-desk workshop, a Claude Managed Agents exercise in the cwc-workshops GitHub repository, provides ready-made. A small pool of workers runs over `analyzeTicker`, and the ceiling on concurrency is left for the developer to choose. Two parts of the app depend on it: the handler that answers the head of research's dispatch, and the Scorecards tab. The code is in `src/lib/analysis.ts` under the name `analyzeMany`.